Three forms of user control accompany giving Claude access to a personal journal through one marketplace connector: deciding whether Claude sees the whole journal or only parts, having each of Claude's requests appear in the journal, and being able to disconnect whenever the user likes. These are the claims solstone makes in the listing for its solstone connector.